**`CLAUDE_CONFIG_DIR` and Claude Code's approval memory**

`CLAUDE_CONFIG_DIR` selects Claude Code's configuration directory, and that directory is `~/.claude` when the variable isn't set. It is where Claude Code records that a user approved server-managed settings, the organization policy delivered from Anthropic's servers, in the security approval dialog. The content of the record varies with the credential used for the settings fetch, for example a saved claude.ai login, a Claude apps gateway sign-in, or an API key.